A successful response when adding a secret to a Claude Tag Bundle says nothing about whether the outside service accepts that secret, because the secret is not tested against the service. The secret also cannot be read back afterward: no API response includes header values, a Basic username or password, a Google Cloud service-account key or an RSA private key. Both behaviors belong to the Claude API's beta Create Bundle Credential endpoint.